**Worked Example: From Edited Files to Branch Cleanup with Commit Commands**

Suppose a developer has installed Commit Commands, a git plugin from the Claude marketplace on claude.com. Git is installed and configured, the repository has a remote origin, and the GitHub CLI (`gh`) is authenticated, as pull request creation requires.

The developer has edited several files. Some edits are staged, meaning marked for the next commit, and others are unstaged. A `.env` file also sits in the project. The developer types:

```
/commit-push-pr
```

Several of the plugin's features bear on this moment. Commit Commands automatically analyzes both the staged and the unstaged changes, and it bases the commit message on the repository's recent commit history. As for the `.env` file, the plugin's listing names protection against accidentally committing sensitive files like `.env` among its key features.

The command commits the work, pushes it to a feature branch and creates a pull request, a proposal to merge the branch's changes. Pull request descriptions from Commit Commands are comprehensive, containing a summary and a test plan checklist.

Later, the feature branch is deleted from the remote repository, but the developer's local copy of the branch remains. A second command handles that leftover:

```
/clean_gone
```

Running `/clean_gone` removes local branches that have been deleted from the remote repository, a description that now fits this feature branch.